# Design note: preparing our team to review EFS Safety Cases

## Background

We are adopting Enterprise Frontier Safeguards (EFS), a beta feature, with customer-owned storage in a Google Cloud Storage bucket. EFS keeps Anthropic Human Review off, which makes Safety Cases ours to review. We plan to send Transcripts and Safety Cases to the same bucket as the Sealed Safety Data.

## Access model

Applying the setup file from the Claude Console leaves our reviewers with no access to cases, so we will add grants in Google Cloud IAM. All folders named here are inside our organization's folder in the bucket.

* **Reviewing** requires list and read on `review-cases/`, `review-summaries/`, `review-notices/`, `review-responses/`, and `transcripts/`. Read access stops at those five folders.
* **Responding** adds the ability to create files under `review-responses/`. Create access covers that folder alone.

## Confirming the handover

The switch away from Anthropic Human Review may need as long as 2 hours. We treat it as done when the workspace's side panel on the Console's Workspaces page shows **My organization** for **Case review by**. Should it fail to show that, we contact our Anthropic account team and hold back real traffic.

## Signals that we will not overread

An **Active** status on the bucket can appear ahead of the first object, so it does not count as proof that storage works. New objects under `slab/` are evidence that Sealed Safety Data is arriving. They say nothing about Transcripts or Safety Cases, which are the files that our reviewers depend on.